**The same JWT passed once and now gets a `401`**

Nothing about the token or the federation rule changed, yet Claude Platform denies a JWT that it accepted earlier. Check whether the token has a `jti` claim. Workload Identity Federation exchanges such an assertion only once, so resending it fails, whether a retry loop sent it or a refresh picked up an unrotated token. Have the workload mint a new assertion for every exchange. To confirm the diagnosis, look in the Claude Console's authentication history for the reason `jti_reused`.